**Q: I ran `/fork` an hour ago and assumed the copy would report its results back into my main chat. Nothing has shown up. Is it broken?**

It's working as designed. In Claude Code, `/fork` copies your conversation into a new background session, and from that point the two conversations are independent. Nothing the copy does enters the original on its own.

To see what the copy did, run `claude agents` to open agent view (research preview) and look at its row, or run `claude attach <id>` with the session ID from the fork confirmation. One route between the two exists: in sessions where cross-session messaging is enabled, either session's Claude can explicitly message the other.